**Standard data retention for CMEK in Legacy ZDR organizations**

**Standard data retention** is the option that makes **Encryption key** appear for a workspace when a Claude Platform organization has legacy zero data retention (Legacy ZDR). Select the workspace on the Claude Console's Data retention page, then select this option, and you can choose a customer-managed encryption key (CMEK). Clicking **Save** brings one more action in these organizations: click **Accept** on the data retention terms. Attaching the key can't be undone.